An engineering team keeps the definition of its code-review bot in a Git repository, and a CI script pushes it live after every merge. The repository is meant to win every time, yet pushes sometimes fail with conflict errors because the script sends a stale revision number.

For a hand-rolled sync loop that owns the agent, Claude Managed Agents allows leaving `version` out. An agent is the stored, versioned configuration of model, prompt and tools. When `agents.update()` (`POST /v1/agents/{id}`) is called without `version`, the update applies unconditionally instead of risking a 409 on a mismatch.

The cost is silence. The most recent update replaces any concurrent one, and neither caller gets an error. A teammate updating the bot at the same moment could be overwritten unawares. For interactive callers, supplying `version` remains the recommended default.